**Q: I thought completion feedback was one organization-wide toggle. Why does our Claude Compliance API feed show two different feedback events?**

The feed tracks the completion feedback setting separately for each product. In `GET /v1/compliance/activities`, the `updates` array of a `claude_organization_settings_updated` activity uses `workbench_completion_feedback_enabled` when the Workbench setting changes and `claude_ai_completion_feedback_enabled` when the Claude.ai setting changes.

Both types share the same shape: `current_value` holds the state after the change and `previous_value` holds the state before it, each an optional boolean that can be null. To follow feedback changes across the Workbench and Claude.ai, check for both `type` values.